**Is there anything in the Claude marketplace for genealogy? I'd like to learn about my ancestors as people and get past a list of names and dates.**

Yes, there is a plugin called AncestralFire, listed in the Claude marketplace for doing genealogy and family history with Claude. Its listing opens with the line "There's more to your family tree than names and dates," which matches what you're after. According to that listing, AncestralFire helps you get to know your ancestors in four respects: their lives, the places connected to them, their stories, and primary historical records. You install it from its marketplace page at claude.com/marketplace/plugins/ancestralfire.